**Isn't a Cowork skill basically one long prompt saved somewhere?**

It can be more than a long instruction. A skill in Claude Cowork is a folder, and that folder can hold four kinds of files, each with its own job:

- **Instructions**, kept in the SKILL.md file, tell Claude what to do.
- **Assets** supply the raw materials for the output.
- **References** show Claude what good work looks like.
- **Scripts** run the repeatable parts the same way every time.

Working together, these four let you encode a real process well enough that Claude can carry it out the way your team would.